# Questions and Answers on the `tres-rollup-rules` Skill

The `tres-rollup-rules` skill belongs to the TRES Finance plugin for Claude Code. It works with rollup rules, which consolidate repetitive sub-transactions into one entry per interval.

**How are proposed rules arrived at?**
The skill describes its main flow as data-driven discovery. Claude is to find candidates from the data, validate every candidate against real transactions, and then present and create the rules. A request to suggest, create or propose rules sets off the whole pipeline, Steps 0–6. Asking "show my rollup rules" produces only a list of existing rules, and "delete a rollup rule" follows a separate deletion procedure.

**Does a rollup erase the underlying entries?**
It does not, because a TRES Finance rollup is non-destructive. The raw sub-transactions are always preserved, and the Rollup Breakdown report continues to show them.

**How long does a new rule apply?**
Normally a rule has neither a start nor an end date, so it covers everything from the beginning of time, indefinitely, and goes on catching new matches. The skill fills in `startDate` and `endDate` only if the user explicitly wants a bounded rule.

**Can the skill say exactly what one given rule would match?**
That work goes to another skill, `tres-rollup-review`. It takes over for the exact impact of a single already-specified rule, for submitted or pending rules that need review, and for requests such as "what would this rule match".

**How does the skill query TRES Finance?**
It sends GraphQL through the `execute` tool of the TRES Finance MCP connector, using `validate_query` beforehand when unsure. Variable keys and nested input fields must be camelCase, as in `internalAccountId` and `balanceFactor`, and never snake_case.